"Didn't the client mention a deadline back in the spring?" An account manager at a design agency is sure it came up on some call, but he can't say which one, and there have been dozens. Circleback, a meeting platform built on Claude, has two capabilities that bear on this, as Anthropic's case study describes them. Its meeting processing pipelines transform conversations into clear, actionable outcomes. Its agentic search capabilities help teams find specific information across their entire meeting history, so a search isn't limited to one call. At the time of the case study, Circleback integrated Claude Haiku 3.5 and Claude Sonnet 4 throughout the platform to power its meeting intelligence.